**Where the task specification is reported**

Anyone looking for the task specification of a deployment's defined outcome, meaning the statement of what the agent should produce, needs a single string. The Anthropic Terraform provider returns it as read-only data among the events sent to every session right after creation. Within the `anthropic_beta_deployments` data source, that string is the `description` attribute of `user_define_outcome`, nested under `items.initial_events`.

```text
items
  initial_events
    user_define_outcome
      description   # what the agent should produce
```